Five Opus models, three Sonnet models, and one Haiku model can return up to 300k output tokens in batch requests. They are Claude Opus 4.6, 4.7, 4.8, 5, and 5.5, Claude Sonnet 4.6, 5, and 5.5, and Claude Haiku 5.5. The list does not name Claude Opus 5.6, Claude Sonnet 5.6, or Claude Fable 5.2. The capability is in beta and takes the `output-300k-2026-03-24` header on the Message Batches API.